A systems administrator is preparing a fresh machine where an agent will read, create and edit Word files, and he needs to know what to install. The docx skill in the resume-generator demo of anthropics/claude-agent-sdk-demos names five required dependencies, to be installed if they are not available:

```bash
sudo apt-get install pandoc
npm install -g docx
sudo apt-get install libreoffice
sudo apt-get install poppler-utils
pip install defusedxml
```

Each serves a separate task. Pandoc does text extraction. The docx package is for creating new documents. LibreOffice handles PDF conversion. Poppler, installed as `poppler-utils`, supplies `pdftoppm` for converting a PDF to images. The defusedxml package provides secure XML parsing. Three of the five come through `apt-get`, one through `npm` as a global install, and one through `pip`.